For years a vineyard sold to the same restaurant group, with no contract covering next season. A competitor then stepped in and the expected orders vanished. The vineyard's California lawyer asks whether anything can be claimed over a deal not yet signed. The claim-chart skill in Anthropic's litigation-legal plugin offers a template for tortious interference with prospective economic advantage, drawn from Restatement (Second) of Torts § 766B.

Its five baseline elements are an economic relationship with probability of future economic benefit, the defendant's knowledge of the relationship, intentional and wrongful (independently tortious or unlawful) acts designed to disrupt, actual disruption, and damages. The template warns that California and several other states require the interfering conduct to be "independently wrongful", meaning a separate wrongful act beyond the interference itself. Because the list is only a baseline, the controlling pattern instruction or statute must be confirmed first.